**Retiring a custom tool that once ran in the background**

Deleting a tool's definition after an async call (a `running` result followed by late results) causes a 400 error on the Claude Messages API, so the definition stays. Where a model lacks mid-conversation tool changes, reply to each new call like this:

```json
{
  "type": "tool_result",
  "tool_use_id": "toolu_03",
  "content": "This tool is no longer available.",
  "status": "failed"
}
```

Models that support those changes, a beta feature, offer a direct way to stop the calls: withdraw the custom tool with a `tool_removal` block.